# How to ask an AI Companion question from a Windows meeting app

These steps follow the AI Companion example for the Zoom Meeting SDK for Windows in the partner-built Zoom plugin (repository anthropics/knowledge-work-plugins). They cover AI Query, the feature that gives AI-generated answers about meeting content. The work begins in `onQueryStateStarted`, which supplies an `IMeetingSendQueryHandler*` once query is active.

**Step 1: offer suggested questions.** Call `GetDefaultQueryQuestions()` on the handler. It returns an `IList<const zchar_t*>*`. Check the list for null, then loop over it with `GetCount()` and `GetItem(i)` and show each entry in the UI.

**Step 2: check the privilege before sending.** Call `CanSendQuery()`. A true result allows `SendQueryQuestion()`, which takes the question as a wide string. After a false result the app needs to ask for the privilege through `RequestSendQueryPrivilege()`.

```cpp
void onQueryStateStarted(IMeetingSendQueryHandler* pHandler) override {
    if (pHandler) {
        IList<const zchar_t*>* defaultQuestions = 
            pHandler->GetDefaultQueryQuestions();
        if (defaultQuestions) {
            for (int i = 0; i < defaultQuestions->GetCount(); i++) {
                const zchar_t* question = defaultQuestions->GetItem(i);
                // Display in UI
            }
        }
        if (pHandler->CanSendQuery()) {
            pHandler->SendQueryQuestion(L"What were the main action items?");
        } else {
            pHandler->RequestSendQueryPrivilege();
        }
    }
}
```

**Step 3: pick up the answer in its own callback.** The reply comes through `onReceiveQueryAnswer`, whose argument is an `IMeetingAICompanionQueryItem*`. Read the answer text with `GetAnswerContent()`, the query's ID with `GetQueryID()` and the time with `GetTimeStamp()`, which yields a `time_t`. The getter for the question text appears in the example as `GetQustionContent()`, without the first "e" of "Question". Check the item's error code before showing the answer to the user.